# Questions and answers about leading an MCP group

Working groups in the Model Context Protocol (MCP) project are headed by Leads, and interest groups by Facilitators. A group can have one person in the role or several.

**Do I have to be a Maintainer to lead a group?**
No. The minimum is Member status in the project. Time spent leading a group counts toward advancement to Maintainer.

**Who handles merges if I am not a Maintainer?**
A Lead or Facilitator without Maintainer status works with a Maintainer on merge decisions.

**What else is expected of a candidate?**
A candidate shows sustained engagement with the group's scope, is able to facilitate across organizations, and represents several perspectives fairly. The candidate also commits to running the group's operations.

**How much time does it take?**
For a working group Lead, the commitment is 2 to 3 hours a week.

**Can a Lead approve changes to the MCP specification?**
No. Lead authority is about operating the group, and specification approval lies outside it.

**Does a Lead have any role in proposals, then?**
Yes. A working group Lead may sponsor Specification Enhancement Proposals (SEPs), provided they fall within the group's scope.